A consultancy brings in outside engineers for six months. The engineering director wants them on one model without web tools, while staff keep a wider choice.

The Claude apps gateway handles this with `managed.policies` in `gateway.yaml`, placing specific groups first and the catch-all last:

```yaml
managed:
  policies:
    - match: { groups: [eng-contractors] }
      cli:
        availableModels: [claude-sonnet-4-6]
        permissions: { deny: ["WebFetch", "WebSearch"] }
    - match: {}
      cli:
        availableModels: [claude-opus-4-8, claude-sonnet-4-6, claude-haiku-4-5]
        enforceAvailableModels: true
```

Members of `eng-contractors` get Sonnet 4.6 only and are denied `WebFetch` and `WebSearch`. The `match: {}` entry covers everyone who authenticated. Setting `enforceAvailableModels: true` makes the Default option in `/model` resolve inside each policy's own list. The contractor policy doesn't repeat that key, because it inherits it from the catch-all.